Setting up a payment or a transfer from Claude, for approval in Mercury, is the job of the tools requestSendMoney and requestTransferMoney. Approval requests have their own tools, named listSendMoneyApprovalRequests, listTransferMoneyApprovalRequests and getTransferMoneyApprovalRequest. All five belong to the Mercury plugin, the Claude marketplace plugin that links a user's Mercury account to Claude for analyzing finances, organizing transactions and moving money.